Someone who asks for an email telling a manager they'll be late to a morning meeting gets a draft without seeing any permission prompt. No permission is needed because the text is handed to the mail or messaging app through the built-in sharing system of the iOS device. Existing conversations and inbox contents stay unread, since only new content is created. That is how the Messages and Email feature of Claude for iOS works, so it suits writing something new and not looking through what has already been received.